# Images and documents in Full content spans

Full content, the Claude API OpenTelemetry content mode that adds model prompts and responses to spans, does not reproduce images or documents. Each one appears only as its type. A span, which is one step in a trace such as a model request, therefore indicates what kind of item was present without holding the image or document itself. In the Anthropic SDK this mode is written `content`.